**Q: Once the Sentry triage agent finds a root cause, how far does it go? Does it fix anything or close tickets?**

It stops at the report. The agent in the Sentry triage quickstart for Claude Managed Agents (`managed-agents/sentry` in anthropics/claude-quickstarts) does not resolve issues, modify code, run Autofix or open pull requests. Its output is the one-page `TRIAGE_REPORT.md`, with evidence, root cause and remediation guidance. The agent also treats everything it reads from Sentry as untrusted data. That covers all Sentry content as well as the output of Seer, which the agent consults for root-cause analysis when it is available.